To decide between registering UI-enhanced tools and a text-only fallback, a Model Context Protocol (MCP) server written in TypeScript can ask whether the client declared `text/html;profile=mcp-app` for the `io.modelcontextprotocol/ui` extension:

```typescript
const hasUISupport = clientCapabilities?.extensions?.[
  "io.modelcontextprotocol/ui"
]?.mimeTypes?.includes("text/html;profile=mcp-app");

if (hasUISupport) {
  // Register tools with UI features
} else {
  // Register text-only fallback
}
```

Looking at what the client advertised before offering extension features is called server-side capability checking. SEP-2133 (created 2025-01-21, kept as a Final historical record) says that servers SHOULD do it.